"How much of our bill is web searching, how much is running code, and how much is plain text in and out?" A finance analyst at a market-research firm has only one combined number and needs to split it.

The Claude API's beta cost report, `GET /v1/organizations/analytics/cost` (header `anthropic-beta: analytics-usage-cost-2026-08-24`), can split it. Grouping by `cost_type` sets `group.cost_type` to `code_execution`, `session_usage`, `tokens`, or `web_search`. The field is null when the combined total is returned.

For more detail she also groups by `token_type`. `group.token_type` is set only when `cost_type` is `tokens`, and it takes one of five values: `cache_creation.ephemeral_1h_input_tokens`, `cache_creation.ephemeral_5m_input_tokens`, `cache_read_input_tokens`, `output_tokens`, or `uncached_input_tokens`. It is null on other rows. With either grouping, `cost.requests` is null, so she reads request counts from an ungrouped response.